**How does a self-hosted Claude Managed Agents server decide that a sign-in token was meant for it? I'm hazy on `iss` and `aud`.**

The `iss` claim names who issued a token, and `aud` names its audience. Each `auth.issuers` entry has a required field for each. `issuer_url` must be written exactly as it appears in the tokens' `iss` claim. `audiences` lists the values that `aud` can carry.

```yaml
auth:
  issuers:
    - name: corp
      issuer_url: https://login.example.com
      audiences: [cma-server]
      roles:
        - group: agent-devs
          role: developer
```

Listing an existing application's client ID in `audiences` admits the tokens that the application already holds. The server then accepts those tokens from anyone who holds one, so do this only if they go nowhere else.